**Full list, please: every action to deny so a workspace has no file or batch access whatsoever. Claude Platform on AWS.**

Nine IAM actions. The two create actions stop uploads and batch submissions, but they cover creation only, so a workspace that must never hold files or batches needs seven more in the Deny:

```json
{
  "Version": "2012-10-17",
  "Statement": [
    {
      "Effect": "Deny",
      "Action": [
        "aws-external-anthropic:CreateFile",
        "aws-external-anthropic:GetFile",
        "aws-external-anthropic:ListFiles",
        "aws-external-anthropic:DeleteFile",
        "aws-external-anthropic:CreateBatchInference",
        "aws-external-anthropic:GetBatchInference",
        "aws-external-anthropic:ListBatchInferences",
        "aws-external-anthropic:CancelBatchInference",
        "aws-external-anthropic:DeleteBatchInference"
      ],
      "Resource": "arn:aws:aws-external-anthropic:us-west-2:123456789012:workspace/wrkspc_01AbCdEf23GhIj"
    }
  ]
}
```

Put your own workspace ARN in `Resource`. Mind the plural in `ListBatchInferences` and `ListFiles`. This document permits nothing on its own, so keep an Allow policy such as `AnthropicInferenceAccess` attached for synchronous inference.